**Spotting which complaints are growing in a Claude feedback workbook**

*Isn't the complaint with the highest count simply the one to look at? Why would I need anything more than totals?*

Totals hide direction. A complaint that appeared 5 times three months ago and 40 times last month tells a different story from one that has held steady over the same period. The trend analysis in a feedback workbook created by Claude tracks both measures: the absolute number of mentions and the rate of change. Together they show velocity and direction, meaning how quickly an issue is moving and which way. Read the two figures side by side to separate a fast-rising problem from a long-standing, stable one.